A mobile developer lets an AI model draft most of each feature, then opens her editor to finish the remainder by hand. She wonders whether the people who build these tools ever worked the same way.

Boris Cherny, Creator of Claude Code at Anthropic, said he did. In the Office Hours interview with Spotify's Niklas Gustavsson, Cherny explained that the model used to write maybe 80% or 70% of the code, depending on the model. He then always had to go into an IDE, an integrated development environment, to do the last mile edits. The biggest thing for him, he said, was not having to edit code anymore: "I just stopped having to do that." His remark came after Gustavsson named Opus 4.5 as probably his own breakthrough and described leaving the IDE himself.